**Forgetting a header should give an auth error, right? I stripped headers from a Claude Tag API call one at a time and got two different statuses.**

That's expected, because the two headers do different jobs. The Claude Tag API (beta, Claude Enterprise organizations only) needs both:

```text
x-api-key: <Enterprise Admin API key>
anthropic-beta: experimental-claude-tag-2026-10-21
```

The `x-api-key` header says who is calling. Leave it out, or send a key that the API doesn't recognize, and the status is `401`. The `anthropic-beta` header opts the request in to the beta, and without it every endpoint answers `404`. A blanket `404` can also mean that the API isn't enabled for your organization, so check that if the beta header is already present.